"Registration does not imply a certain level of skill or training." That sentence follows a statement identifying the firm as an SEC-registered investment adviser, and together they form a general advisory disclosure. Four more templates sit beside it, for performance, forward-looking statements, testimonials and third-party ratings, and a firm is meant to adapt all five to its approved language. They make up the disclosures library in the July 2026 SEC compliance checklist for the compliance skill of Anthropic's Claude for Financial Advisors plugin.